Hired to adapt a spreadsheet agent for a catering company, a freelance developer has two questions on day one. Where is the agent told how to behave, and where is the list of Python packages it depends on?

He is working with the Excel demo agent in the anthropics/claude-agent-sdk-demos repository, a Claude Agent SDK demo whose files sit in `excel-demo/agent`. Two files in that folder answer his questions. `CLAUDE.MD` holds the instructions for the Excel Agent, so he reads it to learn what the agent has been told. `requirements.txt` lists the Python dependencies, and it is the file that pip reads when he reinstalls them into the demo's virtual environment in `.venv`:

```bash
source .venv/bin/activate
pip install -r requirements.txt
```